**We're about to ship a feature that streams Claude's answers, and I'm wondering: can a stream just die halfway? If so, does the user lose everything they were reading?**

It can happen occasionally, and the user loses nothing if you plan for it. A Messages API stream may be interrupted before the reply is complete, for instance because the connection drops or because the API sends an error event during periods of high usage. Preparing takes two steps in any language. First, save the text as it arrives. Second, catch the errors an interruption raises. With the partial text stored, your app decides what the user sees: it can leave that text on screen and send a new request asking Claude to finish the reply.